**What did Claude Code just tell me? A decision guide for version 2.1.323**

Claude Code 2.1.323 added or improved several messages and checks. Match the situation to the entry below.

**A start-up warning about a Bash allow rule.** The warning covers allow rules with a `*` in a variable's value, for example `Bash(PORT=* npm run dev)`. Look for that pattern among your rules.

**A notice naming `CLAUDE_CODE_PERFORCE_MODE`.** It appears once at startup, when Perforce settings are found and the mode is off.

**A warning about a language server.** A plugin's language server couldn't start. The message names the server and says what to check.

**A plugin is not installed, updated or loaded.** Check `engines["claude-code"]` in its `plugin.json`. A plugin outside its stated Claude Code version range is skipped for all three actions, and install and update choose the newest plugin version that fits.

**An MCP server offers fewer tools than expected.** Run `/mcp`, which shows how many of the server's tools were left out because the API would reject their input schema, and why.

**You need a model's input limit from the Claude apps gateway.** Its `/v1/models` states `max_input_tokens` for models whose context window is certain on every upstream.

**A model needs usage credits that are turned off or used up.** An options menu lets you stop, switch to usage credits or upgrade.

**You run Linux with an autofs map.** When `/home` is the map, Claude Code no longer looks up files in `/home` itself at start-up. For a map root deeper than one folder below `/`, set `CLAUDE_CODE_AUTOMOUNT_ROOTS`.